`usage.service_tier` is the Claude Messages API response field that reports the service tier assigned to a request, with a value such as `"priority"` for Priority Tier (the legacy tier that needs an existing capacity commitment). The request parameter `service_tier` only controls which tiers may be used; this field shows the outcome. Reading it with the Anthropic Python SDK:

```python
client = anthropic.Anthropic()

message = client.messages.create(
    model="claude-opus-4-8",
    max_tokens=1024,
    messages=[{"role": "user", "content": "Hello, Claude!"}],
    service_tier="auto",
)
print(message.usage.service_tier)
```